**Scheduled task runs and private-network sites in Claude Desktop 3P**

A scheduled task's run in Claude Desktop on third-party (3P) gets only one exception to the rule that the app asks before each built-in browser action on a private-network site. That exception is the one for a Code session in bypass permissions mode, available in version 19.28495.1 or later. Even then, it applies only after the user starts the run with **Run now**, sends the run a message, or answers any of its prompts. **Allowed sites**, **Allow for this session**, and **Always allow** don't apply in these runs.